Order of events limits what can be preinstalled for Go in a `limited` Claude Managed Agents (beta) cloud environment. First the sandbox installs its listed packages, and only afterward can the agent run commands such as `go env -w GOPRIVATE=go.example.com` or `go env -w GONOSUMDB=go.example.com`. A module from a host that Anthropic's well-known public list does not include therefore gets no benefit from those settings, which skip `sum.golang.org` verification and suit trusted hosts only, if it sits in the `packages` field. Have the agent install it once the session is running.